# Questions and Answers: Data Connections in Claude for Healthcare

*What does the Claude for Healthcare plugin connect to without configuration?*

The plugin, found in the repository anthropics/healthcare, connects five hosted MCP (Model Context Protocol) servers: CMS Coverage, ICD10 Codes, NPI Registry, Clinical Trials and PubMed. They need no setup.

*Where does the plugin refer to them?*

The references are in the plugin's `.mcp.json` file.

*What are the addresses?*

CMS Coverage is at https://hcls.mcp.claude.com/cms_coverage/mcp, and ICD10 Codes is at https://hcls.mcp.claude.com/icd10_codes/mcp. NPI Registry answers at https://hcls.mcp.claude.com/npi_registry/mcp, and Clinical Trials at https://hcls.mcp.claude.com/clinical_trials/mcp. PubMed has a different host name from the other four: https://pubmed.mcp.claude.com/mcp.

*How does the plugin reach a hospital's patient records?*

That is the job of the fhir skill, one of the procedures that Claude reads. FHIR is a standard for exchanging health data, and the skill connects to a hospital's FHIR R4 server. It then pulls a patient's clinical data and notes and extracts structured findings.

*Which hospital systems does the fhir skill name?*

It names Epic, Oracle Health/Cerner, MEDITECH and athenahealth, and it also covers any SMART-on-FHIR endpoint.

*Is fhir-developer the same thing?*

No. The fhir-developer skill is separate and serves as a FHIR API development guide for building healthcare endpoints.